**Defining a project in the Aqua plugin**

What is the goal, which problem is being solved, and who are the users? In the Aqua plugin from the Claude marketplace, the answers are captured before the technology direction is settled. That direction then comes either from the user's own stack preferences or from research into the options. Together these steps define the project and make up stage 1 of the AQUA workflow, carried out by the component called `aqua-discover`.